**Preparing the README for a new playground entry**

Before a pull request for a new entry is opened in anthropics/claude-code-playground, the entry needs its own README.md, and PREFLIGHT.md must be worked through. That README is not written from a blank page. It begins as a copy of a template placed in the entry's folder, where the author completes all sections and removes the comments. The Anthropic DevRel team maintains the repository and is not yet taking contributions from outside Anthropic. The file to copy is `_template/README.md`.